**Turning a blocked host into an allowed one with the Claude Tag API**

Reversing a rule in a Claude Tag Bundle, from block to allow or from allow to block, takes a single update that states the entry's ports, HTTP methods, and path patterns along with the new direction. A body consisting only of `{"action": {"type": "allow"}}`, sent for a block entry, fails with status `400` and no error code to explain it. The fix is to add `match` with `ports`, `methods`, and `path_patterns` beside `action` in that `POST /domains/{domain_id}` request. The Claude Tag API is in beta and restricted to Claude Enterprise organizations.